Three documents feed a grant-writing assistant on the Claude API, and the developer had been concatenating them into one prompt. Each has its own proper place, decided by who controls it and whether the user expects Claude to trust it.

The applicant's outline is something the user expects Claude to follow, so it can go in a user message.

The company's house rules live in a file that only the operator controls. That file can go in a `role: "system"` message on a model that accepts system messages. It is loaded once, and each updated version is appended, with the earlier one left in place so that preserved thinking stays valid.

The third is a comments document that outside reviewers can edit and that the applicant wouldn't expect Claude to trust. Its text belongs only in a `tool_result` block, the block that returns tool output.